A trainer has two minutes to explain to new staff why Claude offers both a place to keep reference documents and a separate way to package procedures. She needs a line that people will remember.

Anthropic's "Skills explained" guide supplies one for these two features, Projects and Skills. Projects say "here's what you need to know." Skills say "here's how to do things."

The difference also covers reach. A Project provides a knowledge base that a person works within, with its material loaded for conversations in that project. A Skill, a folder of instructions, scripts and resources that Claude loads when relevant, provides capabilities that work everywhere, in any conversation and any project. The trainer can tell staff to put the facts of one initiative in a Project and to put a method they will reuse across initiatives in a Skill.